An alert email from a self-hosted Claude Managed Agents server that arrives with no link points to a missing console address. The server builds the link from the address where people open the console on that server, and it has no default for that value. Supplying an address such as `https://cma.example.com` gives the risk detection alerts their link. The setting to fill in is `console.url`, and its environment variable is `CMA_CONSOLE__URL`.